Mastodon, Bluesky, Threads, and X (Twitter) appear alongside Reddit, Snapchat, Pinterest, YouTube, TikTok, LinkedIn, Facebook, and Instagram as destinations for posts from one Claude marketplace plugin. Counted together, they make 12 social platforms. The plugin whose listing names all twelve as places it prepares posts for is Social Media & Scheduling - Automations.app.